An observability engineer traces a nightly job that calls Claude from a shell script. The requests already join the job's trace, but she also wants the job's context values sent along with them.

The Anthropic CLI (`ant`) does this with OpenTelemetry baggage, the context values that travel with a trace. Version 2.9.0, released 2026-11-10, began reading the `BAGGAGE` environment variable. While tracing is on, API requests send its value in the `baggage` header, the same way they continue the trace in `TRACEPARENT`.

Tracing has to be on. Since 1.41.0 (2026-10-14), spans are exported when `OTEL_EXPORTER_OTLP_ENDPOINT` or `OTEL_EXPORTER_OTLP_TRACES_ENDPOINT` is set, and otherwise tracing is off.

```sh
export OTEL_EXPORTER_OTLP_ENDPOINT=<collector URL>
export BAGGAGE=<baggage value>
```